**Q: First time batching with Claude in Python. What exactly goes in the `requests` list? Just my prompt strings?**

Not bare strings. In the Anthropic Python SDK, each entry you send to the Message Batches API is a `Request` with two fields. `custom_id` is a label that you choose, and it comes back on the result so you can tell which request was answered. `params` holds the Messages API parameters for that one request.

```python
from anthropic.types.message_create_params import MessageCreateParamsNonStreaming
from anthropic.types.messages.batch_create_params import Request

entry = Request(
    custom_id="request-1",
    params=MessageCreateParamsNonStreaming(
        model="claude-opus-5-6",
        max_tokens=16000,
        messages=[{"role": "user", "content": "Summarize climate change impacts"}]
    )
)
```

Your prompt lives in `messages`, inside `params`. Build one `Request` per prompt and pass the list to `client.messages.batches.create(requests=[...])`.